When a new version is installed on macOS while Claude Desktop is open, new windows and some features may fail until the person relaunches, even though the open window still works. Timing therefore matters for administrators of third-party (3P) deployments who replace an earlier install. Pick a moment when the app isn't running on the Mac to deploy the Claude Desktop `.pkg`.